**Timeline of one `/code-review` run**

The `/code-review` command, part of the code-review plugin in anthropics/claude-plugins-official, reviews a pull request (PR) in a fixed order. A run proceeds as follows.

**Step 1: eligibility.** A haiku agent checks four stopping conditions: the PR is closed, it is a draft, it needs no review (an automated PR, or a trivial and obviously correct change), or Claude has already commented on it. Any one of them ends the run.

**Step 2: guideline discovery.** Another haiku agent returns the paths, not the contents, of the relevant CLAUDE.md guideline files. These are the root CLAUDE.md, if it exists, and any in directories holding files the PR modifies.

**Step 3: summary.** A sonnet agent views the PR and summarizes its changes.

**Step 4: parallel review.** Four agents work independently and at once. Two sonnet agents audit CLAUDE.md compliance, and two Opus agents hunt for bugs. All receive the PR title and description.

**Steps 5 and 6: validation and filtering.** Each issue raised by the bug agents, numbered 3 and 4, goes to parallel subagents that must confirm it with high confidence. Opus subagents handle bugs and logic issues, and sonnet agents handle CLAUDE.md violations. Whatever is not validated is dropped.

**Step 7: report.** The findings are printed to the terminal, or, when none remain, the line "No issues found. Checked for bugs and CLAUDE.md compliance." Without the `--comment` argument the run stops here and nothing reaches GitHub. With `--comment` and no issues, a summary comment is posted through `gh pr comment`.

**Steps 8 and 9: inline comments.** These steps run only when `--comment` was given and issues were found.